To make a rule fire only when more than one thing is true, such as a certain kind of file path together with certain added text, the hookify plugin from Anthropic's claude-plugins-official repository uses a `conditions` list in the rule file's YAML frontmatter. Every item names a `field` to inspect, an `operator` for the comparison and a `pattern` to compare against. If any one item fails to match, the rule does not trigger, because hookify requires every condition to match.

```yaml
conditions:
  - field: file_path
    operator: regex_match
    pattern: \.tsx?$
  - field: new_text
    operator: regex_match
    pattern: (API_KEY|SECRET|TOKEN)\s*=\s*["']
```